Owner and Organization Admin are the two roles held by the person who sets up a platform for Enterprise Frontier Safeguards (EFS, beta) on Claude models on Google Cloud (Google managed). Owner applies to the Google Cloud project. Organization Admin applies to the Anthropic organization, which has conditions of its own: it has to be on the Claude Console (platform.claude.com), and it has to have been created as a company rather than through Google Cloud Marketplace. A platform means a company serving Claude to its own end customers.